A land surveyor's assistant often measures plots, finds centers of shapes and checks where boundaries overlap, and he asks whether Claude's location connector offers anything beyond routing. The Mapbox connector's listing in the Claude marketplace includes a set of tools with geometric names, plus two others:

```
area_tool
bbox_tool
bearing_tool
buffer_tool
centroid_tool
convex_tool
destination_tool
difference_tool
distance_tool
intersect_tool
length_tool
midpoint_tool
nearest_point_tool
nearest_point_on_line_tool
feedback_tool
list_public_tokens_tool
```

These appear on Mapbox's listing alongside tools such as directions_tool and isochrone_tool. The listing presents them by name, so he can see at a glance that area, distance, length, centroid and intersection each have a tool named for them.